**Remote templates versus built-in servers in Claude Desktop on 3P**

Picking Box or the Microsoft 365 remote connector while configuring Claude Desktop on third-party (3P) deployments fills in a form, but the server that it describes still runs outside the app. These choices are remote templates. They differ from built-in servers, which are MCP servers bundled with Claude Desktop, including a separate built-in Microsoft 365 server. The in-app configuration window keeps the two kinds apart in its **Add server** menu.